Giving a Python application a named helper agent with the Claude Agent SDK takes a dict that maps names to definitions. The dict is passed as `agents` to `ClaudeAgentOptions`, and those options are then passed to `query`. Here the key `"code-reviewer"` names a read-only subagent that uses the `"sonnet"` model alias. The value stored under the key is an `AgentDefinition`, imported from `claude_agent_sdk`.

```python
from claude_agent_sdk import query, ClaudeAgentOptions, AgentDefinition

options = ClaudeAgentOptions(
    agents={
        "code-reviewer": AgentDefinition(
            description="Use for quality, security, and maintainability reviews.",
            prompt="Identify security vulnerabilities and suggest specific improvements.",
            tools=["Read", "Grep", "Glob"],
            model="sonnet",
        ),
    },
)
```